# Who says what about the Claude Team plan for scientists

Anthropic's page for the Claude Team plan for scientists contains two kinds of statement about what Claude does: the company's own descriptions and reports from researchers whom it quotes.

**Anthropic's claims about capability**
1. Claude generates hypotheses and tests them.
2. It writes code and runs analyses on a researcher's data.
3. Compute scales on demand from a laptop up to hundreds of GPUs.
4. Claude Science, the research workbench included in the plan, runs analyses, searches databases and traces steps from data wrangling to publication.

**Anthropic's claims about rigor and ownership**
1. Claude cites its sources and shows the math behind its results.
2. When the evidence doesn't support a claim, Claude pushes back.
3. Research data remains the group's own; the wording is "Your research data stays yours."

**Researchers' reports**
One researcher described a change in timescale: "We have taken data harmonization projects and standards development efforts that would have taken a decade to complete and realized them in months."

A second researcher described medicinal chemistry tasks. In that account, Claude extracts structure-activity trends from dense SAR (structure-activity relationship) tables and converts chemistry shown in images into reaction steps and SMILES, a text notation for molecular structures. The same group built a medicinal chemistry agent using Claude, which reasons over structures, computed and predicted properties, and experimental data in order "to flag liabilities and surface which series are worth advancing."

Each quotation reports the experience of one researcher or group.